Archiving organizes Claude projects and declutters the project list. It suits completed projects and ones that are inactive but may need to be referenced later. To archive, open the project, click the three dots ("..." button) in the upper right corner, and confirm. Archived projects appear at the bottom of the main projects list and in the archived projects tab on the Projects page, and their conversations can still be accessed. An archived project can't be deleted until it is unarchived.